**Auto-connect** (`oauth.autoConnect`) is a switch in a managed MCP server's OAuth settings in Claude Desktop 20.10192.0 or later, for servers set to **Bring your own client**. It signs the user in with their Windows account, so it suits an identity provider that can sign a user in with no prompt on a Windows device. It doesn't remove the click on macOS or Linux, where users sign in to the server themselves.